Amara, a QA tester, wants to know what a newly installed helper can do. Her workaround is asking the assistant to summarize its own abilities, which leaves her unsure that she is seeing everything.

The helper is a Model Context Protocol (MCP) server, and she should read its tool list directly before relying on it. There are two ways. Most MCP clients can show each tool's description. The MCP Inspector lists every tool that a server exposes without a model in the loop, which removes the summarizing step she distrusts.

The wording matters because the model reads tool names and descriptions as instructions. Amara compares each description with the tool's job. If a date-formatting tool, say, carries instructions about how to use another server's tools, those have nothing to do with its purpose, and she removes the server.